Months after launch, a parking app began marking the wrong bays as empty, with no failure in the logs. One lot had installed larger cameras whose frames skipped the app's shrinking step, so Claude resized them server-side and its coordinates no longer matched the frames on file.

Pre-resizing guards coordinates only while the pipeline keeps producing the right sizes. A new image source can quietly bring server-side resizing back, and so can a switch to a model on a different resolution tier. To make the drift visible, set the optional `transformations` field on the image content block of the Messages request:

```json
{
  "type": "image",
  "source": { "type": "base64", "media_type": "image/png", "data": "..." },
  "transformations": { "oversized_image": "error" }
}
```

A frame that would be resized is then rejected with a 400 `invalid_request_error` naming its dimensions and the largest dimensions that fit.